**Q: Before I allow `claudeAiImport.exportEnabled`: what's in a Claude Desktop export? I've been assuming it holds no secrets.**

It can hold secrets. In third-party deployments, Claude Desktop v4.23118.0 (2026-11-05) changed `claudeAiImport.exportEnabled` so that an export also holds attached files, projects and their files, memory, scheduled tasks, saved skills, uploaded plugins, some preferences and local MCP servers. Passwords or API keys in any of those are included in the export. Two things are left out: sign-ins, and the variable values of the MCP servers. A key written in a project file or an attachment, for example, goes into the export along with that file.